**Q: html-plan's pack step printed some warnings about my page. I assume any warning blocks the output, so I have to clear all of them first?**

No, only errors stop the write. When `pack.mjs`, the packer in the html-plan plugin (anthropics/claude-plugins-community), processes a plan, it lints every block with the same parsers the browser uses, and it also lints the shape of the plan's tree of claims.

The findings come in two kinds. An error prevents the packed file from being written. A warning is a budget for words or for phone width. The skill's blocks reference says of warnings: "fix them or accept them knowingly." You may leave one in place, but only after deciding that the overrun is acceptable.